Resending is the wrong response when a Claude Compliance API project delete, in the new projects experience, returns this 403 `permission_error`:

```text
One of the organizations your API key reaches has compliance settings that do not allow this kind of project to be deleted through the Compliance API, so this request cannot tell whether the project exists. Nothing was deleted.
```

Content that needs deleting goes through the organization's Anthropic representative instead. The matching value in `error.details.error_code` is `organization_compliance_restricted`.